**Q: What stops the secrets file from code-modernization's modernize-assess ending up in a git commit?**

Two measures, both triggered when credentials are found. First, Claude is told to ensure that `analysis/.gitignore` contains these entries, creating the file or appending to it:

```
SECRETS.local.md
*.local.patch
```

Second, in a git repo it has to confirm that the ignore rule works before it writes any finding:

```
git check-ignore -q analysis/$system/SECRETS.local.md
```

Here `$system` is the name of the system being assessed, and `SECRETS.local.md` is the credential inventory that the command keeps apart from the shareable `ASSESSMENT.md`. The order matters: the check comes first and the findings are written afterwards.